A university IT lead wants lab machines to run Claude Desktop only through the department's own provider, with no option to sign in to Claude.ai instead.

The setting for this is `deploymentMode`, added for third-party (3P) deployments in Claude Desktop v4.16336.0 (2026-11-03). It has three values: `3p` runs the app only on the third-party setup, `1p` only signed in to Claude.ai, and `any` as each person chooses.

For the lab, the value is `3p`, with three conditions. The key is not read from a bootstrap server. The same profile must hold the provider or `bootstrapUrl`, or Claude.ai's sign-in opens. And machines on older versions read only `disableDeploymentModeChooser`, which Setup no longer offered as of that release, so that key should be set to `true` as well.